Lena supports two subsidiaries. One reaches Claude through Google Cloud, the other with an Anthropic API key, and both want quicker answers while coding.

Fast mode in Claude Desktop on third-party (3P) 20.10192.0 or later provides this, at a higher cost per token. Lena enables it for Code sessions by setting `supportsFastMode` to `true` on a model's `inferenceModels` entry, but each provider adds a condition.

On Google Cloud's Agent Platform, the setting works for Claude Fable 5.2, and `inferenceVertexRegion` has to be `global`, `us`, or `eu`. For the subsidiary that uses the Claude API with an API key, marking the model is not enough. Fast mode must also be allowed by the Claude Console organization to which the key belongs. If that organization doesn't allow it, the session simply runs at standard speed.